**Bluenote: AI Agents for Life Sciences Paperwork**

Bluenote is a small life sciences company in North America. It uses Claude, through the Claude Platform, to build AI agents for life sciences organizations. The agents support regulatory workflows, technical documentation, manufacturing and supply chain operations, with the aim of letting researchers focus on science instead of paperwork.

The problem Bluenote addresses is the documentation involved in bringing a treatment to market. Regulatory submissions, clinical trial reports and quality validations are all essential, yet they can take days or weeks of a researcher's time. Fatima Sabar, Bluenote's CEO and Founder, put it this way: "No PhD scientist with 20 years of experience wants to spend half their time on FDA paperwork."

Bluenote's agents automate this work under several controls. They operate with guardrails and data traceability, and they highlight calls to action, which are points where a human expert should add context and review the output.

The agents also fit into the client's existing setup. Bluenote integrates with the systems and data warehouses that a client already uses, so that established practices are not disrupted and regulatory standards are not compromised. According to Anthropic's case study of the company, the agents securely retrieve data from clients' data warehouses and quality management systems, which gives end-to-end data traceability and consistency.

Beyond producing new material, the agents examine what a client has already written. They identify gaps in existing documentation based on the latest regulatory guidelines, and they propose opportunities for increased compliance and quality.